**Worked example: equipping @Claude for an on-call team**

Suppose an engineering team watches its systems in Datadog, gets paged through PagerDuty and coordinates in Slack. It wants Claude Tag (@Claude) to help, using the plugins in the GitHub repository anthropics/claude-tag-plugins.

The team begins by registering the marketplace and then installs Datadog:

```bash
claude plugin marketplace add anthropics/claude-tag-plugins
claude plugin install datadog@claude-tag-plugins
```

The datadog plugin covers logs, metrics, monitors, dashboards, SLOs, events, traces and incidents. Once it is installed, its skills switch on automatically whenever they are relevant.

Next the team adds pagerduty, whose scope is incidents, who's on-call, schedules, escalation policies and services. Two other monitoring plugins are available if the team adopts those tools later. The grafana plugin handles dashboards, datasource queries, alerting, annotations and folders, and the sentry plugin handles issues, events, projects, releases and stats.

For the on-call work itself, the team picks claude-tag-oncall, described as oncall for @Claude in Slack. It supports alert triage, incident investigation, sitreps, postmortems and rotation handoff.

If the team later needs to adjust its agent or work out why a skill is not loading, claude-tag-troubleshoot is the relevant plugin. Its purpose is configuring and debugging @Claude agents, and it addresses agent scopes, profiles, connections and plugin/skill loading. Its contents are a slash command and two skills that consist only of documentation.